**Q: Where's the org-wide on/off switch for Claude in Chrome? My screen doesn't match my colleague's screenshots.**

Open the Claude in Chrome settings directly at https://claude.ai/admin-settings/browser-extension. On Team and Enterprise plans, that link leads to one of two places, depending on your layout:

* **Organization settings > Claude in Chrome**
* **Browser access** in **Organization settings > Capabilities**

Either destination is correct, which likely explains the mismatch with the screenshots. Once there, turn Claude in Chrome on or off, and the choice applies to your organization. The browser built into Claude Desktop is controlled separately, through the **Built-in browser** setting in **Organization settings > Capabilities**.